**How does the Zoom plugin's phone service example request call history for a range?**

The Phone API Service Pattern example in the Zoom plugin, part of Anthropic's knowledge-work-plugins repository, does it in a JavaScript function named `getCallHistory(accessToken, from, to)`. It turns `from` and `to` into a query string with `URLSearchParams`, then appends that string to the `call_history` endpoint of the Zoom Phone API and fetches it:

```javascript
export async function getCallHistory(accessToken, from, to) {
  const qs = new URLSearchParams({ from, to }).toString();
  const res = await fetch(`https://api.zoom.us/v2/phone/call_history?${qs}`, {
    headers: { Authorization: `Bearer ${accessToken}` },
  });
  // status check and row normalization follow
}
```

So the full URL is `https://api.zoom.us/v2/phone/call_history?${qs}`, where `qs` holds the two parameters.